A front-end developer builds a summary box for a chat bot, knowing it would display natively in Slack, and wonders how the same post can look right in a browser. Vercel's Chat SDK renders a card's JSX natively on Slack, as Block Kit, and on Teams, as Adaptive Cards. Its web adapter has no card renderer in v1 and sends the card's `fallbackText` instead.

Anthropic's Chat SDK × Claude Managed Agents quickstart (`managed-agents/chat-sdk` in `anthropics/claude-quickstarts`) turns that limit into a second rendering. It makes the `fallbackText` a fenced ```` ```card ```` block containing JSON. The browser page, `web/app.tsx`, recognizes that fence and draws it as a styled card. The bot therefore makes one post with two renderings: native JSX on Slack or Teams, and the JSON fence on the web.